**Our log alert hasn't fired, so I figure it's too early to renew the environment key on self-hosted Claude Managed Agents. Right? It expires in about 45 days.**

You can renew now, because the renewal window opens before the warning starts. An environment key is valid for 365 days, and two different thresholds apply near the end:

- **Last 60 days:** The server chart's `helm upgrade` stores a new key for the one that the Helm charts created.
- **Last 30 days:** The server logs a warning on each request that uses the key. It starts `environment key is within 30 days of expiry`.

At 45 days out, you're inside the renewal window but the logs are still quiet. Restart the dispatcher after the upgrade so that it reads the new key. The charts renew only their own key.